**Avoiding needless sign-ins when introspection breaks**

An MCP client that receives a `401` signs the user in again. A Model Context Protocol (MCP) server that validates tokens by calling an introspection endpoint therefore shouldn't reply `401` when that call fails. The endpoint may be unreachable, it may return an error, or it may send its own `401` because the authorization server refused the MCP server's credentials. In each of these cases the status to return to the client is a `5xx`.